**Data retention page: selecting a customer-owned bucket**

A workspace's **Data retention** page in the Claude Console is where you assign it a customer-owned Amazon S3 bucket that has passed its test. Select the **Enterprise Frontier Safeguards** card, choose the bucket under **Sealed Safety Data storage**, and save the workspace. The change doesn't take effect right away, so finish it before the workspace carries traffic that you need stored in your bucket. Selecting the bucket also ties it to the current organization, which you should treat as permanent. Enterprise Frontier Safeguards is in beta.